**Does fast mode need its own model ID or a separate agent setting in Managed Agents? I'd like an agent on `claude-opus-5-5` to use it.**

Neither is needed. Fast mode for a Claude Managed Agents agent is a field called `speed` in the object form of `model`, the same object that carries `effort` and `inference_geo`. Keep the regular model ID under `id` and set `speed` to `"fast"`:

```json
{
  "name": "Quick assistant",
  "model": {"id": "claude-opus-5-5", "speed": "fast"}
}
```

If the agent currently has `model` as a bare string, change it to the object form first, since a string holds only the model ID. The `speed` setting applies only on a model that has fast mode, so confirm that before copying it to an agent on a different model.